**I've done program evaluation for years, so I'm curious: why does Prosper Global single out Claude for learning work?**

Nayid Orozco, who manages Prosper Global's Claude deployment, gave three strengths as the reason. Orozco said Claude is strong at operational research, at learning work, and at analyzing qualitative datasets, and that this makes it particularly well suited to helping the humanitarian sector use the learning from its own work. According to Orozco, that is exactly the kind of data learning Prosper Global's work depends on. This is Orozco's assessment, given in a Q&A with Anthropic about the organization's 13-team pilot, in which the monitoring, evaluation, and learning (MEL) team is one of the two heaviest users of Claude.